**Q: I'm new to running incidents, and writing updates for leadership and customers while everything is on fire stresses me out. Can the Rootly plugin for Claude help with that part?**

The plugin's `incident-communications` skill is built for that job. It drafts updates from Rootly incident evidence, and it covers four kinds: responder updates, executive updates, customer updates and incident commander handoff updates. The plugin's listing in the Claude marketplace names stakeholder briefs and status-update drafts as its uses. Two slash commands, `/announce` and `/brief`, are aliases for this skill, and a separate command, `/handoff`, prepares a Rootly shift handoff or incident commander handoff.